# Worked example: one case's notices for one month, oldest first

An administrator wants to read, in sequence, the notices that Anthropic sent about one compliance review case during November 2026. The tool is List Review Notices in the Claude API's beta Compliance API, which an Admin API key with the `read:compliance_review_cases` scope can call.

With no parameters, the call returns up to 20 notices, newest first:

```bash
curl https://api.anthropic.com/v1/compliance/review/notices \
    -H 'anthropic-version: 2026-10-21' \
    -H "Authorization: Bearer $ANTHROPIC_API_KEY"
```

Three refinements narrow it.

*The case.* Setting `case_id` to an `rvc_...` ID keeps only notices whose `case_ids` include that case. If the key can't read the case, the list comes back empty.

*The window.* A lower bound is either `created_at[gt]` (after the time) or `created_at[gte]` (at or after it). An upper bound is either `created_at[lt]` (before) or `created_at[lte]` (at or before). All four are optional date-time values.

*Order and size.* `order=asc` puts the oldest notice first, in place of the default `desc`; sorting is by `created_at`, then by `id`. The largest `limit` is 100.

```bash
curl -G https://api.anthropic.com/v1/compliance/review/notices \
    --data-urlencode "case_id=$CASE_ID" \
    --data-urlencode "created_at[gte]=2026-11-01T00:00:00Z" \
    --data-urlencode "created_at[lt]=2026-12-01T00:00:00Z" \
    --data-urlencode "order=asc" \
    --data-urlencode "limit=100" \
    -H 'anthropic-version: 2026-10-21' \
    -H "Authorization: Bearer $ANTHROPIC_API_KEY"
```

The result may include a notice from just before November 1. The `created_at[gte]` filter deliberately returns slightly older notices so that polling clients miss none. For an exact month, the administrator checks each notice's `created_at`, the time when Anthropic sent it, and drops the early ones.